**The Structure of "AI Capabilities and Limitations" on Claude Academy**

Claude Academy, found at academy.claude.com, offers a course titled "AI Capabilities and Limitations". The course runs to 13 lessons and closes with a Course Quiz and a completion badge. Its lessons fall into three parts: an opening group, a core of four topics, and a closing group.

The opening group is labeled "Getting started" and holds three lessons. In order, they are "Intro to AI Capabilities and Limitations", "What We Mean by AI" and "How AI Gets Its Character".

The core of the course consists of four topic sections: Next Token Prediction, Knowledge, Working Memory and Steerability. All four follow the same two-lesson pattern. The first lesson carries the name of the topic, and the second is a "Try It Out" lesson for that topic. The Knowledge section, for example, contains "Knowledge" followed by "Try It Out: Knowledge", and the Steerability section contains "Steerability" followed by "Try It Out: Steerability". Four sections of two lessons each contribute eight lessons to the total.

The closing group, "Putting it all together and next steps", comes after the four topic sections and includes "When Properties Collide" and "Next Steps". Three opening lessons, eight core lessons and two closing lessons add up to the 13 that the course lists. The Course Quiz and the completion badge follow at the end.